**Onboarding note for a new engineer: our first code execution request**

Welcome to the team. Your starter task uses the code execution tool, which gives Claude a secure, sandboxed container for Python and Bash. Within one API conversation Claude can analyze data, draw visualizations, perform complex calculations, create and edit files, process uploaded files, and iterate on a solution. One property to remember: container data is retained for up to 30 days, so the feature is not eligible for zero data retention (ZDR).

Run this with the Python SDK:

```python
client = anthropic.Anthropic()

response = client.messages.create(
    model="claude-opus-5-6",
    max_tokens=4096,
    messages=[
        {
            "role": "user",
            "content": "Use the code execution tool to list the prime numbers below 200",
        }
    ],
    tools=[{"type": "code_execution_20250825", "name": "code_execution"}],
)

print(response.to_json())
```

We chose `code_execution_20250825` because the task needs only Bash commands and file operations, which this version supplies with the same behavior on every supported model. Programmatic tool calling (sandbox code calling the request's other tools) and REPL state persistence would need `code_execution_20260120` or later.

The request sends no `anthropic-beta` header. None of the three current versions (the two above plus `code_execution_20260521`) asks for one, each supported model accepts all three, and the legacy beta headers remain valid if you meet them in older services.

The feature is stable on the Claude API, Claude Platform on AWS, Claude Models on Google Cloud (Anthropic managed) and Microsoft Foundry (hosted on Anthropic). Claude Mythos Preview (`claude-mythos-preview`) has narrower coverage: the Claude API and Microsoft Foundry.